**What results does RileyBot claim from using Claude?**

Anthropic's case study on RileyBot, the K-12 learning assistant, lists five things the product does with Claude. It increases students' self-efficacy and confidence in learning. It reduces classroom disruption by helping students get unstuck quickly. Its responses are age-appropriate and based on each student's learning needs. Teachers and parents get complete transparency into AI interactions. Finally, it maintains strict safety standards for K-12 students. The case study states these five outcomes qualitatively, without attaching figures to them.